**What `CLAUDE_GATEWAY_IDP_CONNECT_BY_HOSTNAME` doesn't cover**

`CLAUDE_GATEWAY_IDP_CONNECT_BY_HOSTNAME=1` (v2.1.331 or later) changes how the Claude apps gateway addresses its identity provider through a forward proxy, sending hostnames in place of IP addresses. Three other kinds of request keep connecting by IP address: `provider: anthropic` upstreams, their Workload Identity Federation token exchange, and telemetry exports to `telemetry.forward_to`. If the gateway uses any of them, configure the proxy to allow `CONNECT` to those hosts' IP addresses.